A support-tools developer has a list of everything her agent saved across conversations and spots one entry worth reading in full, along with an earlier version of it. She needs the text of each.

In Claude Managed Agents, the saved material lives in a memory store. Anthropic's "Agents that remember" workshop takes a `memory_id` or `memory_version_id` from the list output and passes it to a retrieve command in the `ant` CLI:

```bash
ant beta:memory-stores:memories retrieve \
  --memory-store-id "$MEM" --memory-id <mem_...>

ant beta:memory-stores:memory-versions retrieve \
  --memory-store-id "$MEM" --memory-version-id <memver_...>
```

The first command fetches a single memory entry, and the second fetches a single version from the edit history. Retrieve defaults to `--view full`, so the `content` field is populated with no extra flag. `$MEM` is the ID of the memory store, and the IDs come from the matching `list` commands.